Before approving a Claude-powered trip planner for iPhone, an engineering lead asks what the credential on each traveler's phone can do and how long it lasts. She also wants the app to measure a long itinerary before sending it.

With App Attest, the method by which a genuine iOS or macOS installation authenticates to the Claude API, the credential is an access token with three limits. It is scoped to the developer's workspace. It expires after 1 hour. It permits two operations only: sending messages and counting tokens.

Both of the planner's needs fit within those limits, since it can count the tokens in an itinerary and then send the message. Any other Claude API operation is out of the token's reach. The Claude for Foundation Models Swift package, which is in beta, requests new tokens as the old ones expire.